A leftover bearer token in a shell can decide how an Anthropic SDK client authenticates to Claude in Amazon Bedrock (`bedrock-mantle`). Bearer tokens, which AWS calls Amazon Bedrock API keys, replace request signing, and the one in the environment outranks AWS keys set alongside it, including `AWS_ACCESS_KEY_ID`, `AWS_SECRET_ACCESS_KEY` and `AWS_SESSION_TOKEN`. Only credentials handed to the client at creation come ahead of it, and those win over both kinds of environment setting. The variable that carries the token and has this priority is `AWS_BEARER_TOKEN_BEDROCK`.